Role names looked too long to a backend developer at a bike-rental app, so she swapped in her own `RoleDigest` before deploying the AWS CloudFormation template. The Claude Console's **Test setup** now fails with "Anthropic could not assume the verify role".

She is connecting an Amazon S3 bucket as customer-owned storage for Enterprise Frontier Safeguards (beta), and her roles don't have fixed names such as `anthropic-efs-ingest`. In the CloudFormation console, she opens the stack whose deploy succeeded and reads **Created time** on **Stack info** and `BucketName` on **Outputs**. If **Created time** is when she first deployed for this bucket, she does the following:

1. Delete the stack, which leaves its bucket and KMS key behind.
2. Delete that unused bucket, plus any failed stack with the name in the **Connect storage** dialog's command.
3. Run the dialog's command with the dialog's file.